Every thirty seconds, Olu's dashboard asks a Model Context Protocol (MCP) server for its tool list to see whether anything changed. He supports both HTTP and STDIO servers and wants one way to be told about changes without asking repeatedly.

The `subscriptions/listen` RPC does this. SEP-2575 ("Make MCP Stateless", Final, created 2025-06-18) introduces it so that a client can open a long-lived channel for notifications outside the context of a specific request. It replaces the previous HTTP GET endpoint and ensures consistent behavior between HTTP and STDIO. Olu sends a `subscriptions/listen` request and opts in through the required `notifications` field:

```json
"notifications": { "toolsListChanged": true }
```

The server acknowledges first, then delivers `notifications/tools/list_changed`, provided it supports that type. On HTTP the request is a POST answered by an open SSE stream.

SEP-2575 is preserved as history, and the current MCP specification is authoritative.